To test a new reporting script, a developer makes a few edits in Claude Code and queries for them straight away. The edits are missing, and the script is not necessarily at fault. Analytics data typically shows up within 1 hour of the activity finishing, and anything not yet more than 1 hour old is held back to keep paginated results consistent. This delay is normal behavior for the Claude Code Analytics API.